**Q: I saw "two hours" quoted for Outtake's Recon Agent. That's the typical investigation length, correct?**

Two hours was the record, not the norm. As reported in Anthropic's article of July 22, 2026, sessions of the Recon Agent, Outtake's autonomous cyber investigator built on Claude, ran a median of 16 minutes. They routinely stretched to an hour and beyond. The longest run up to that date lasted two hours of agentic work before returning results. The article gives these figures after noting that Outtake's investigations, which trace the full network behind an impersonation such as a cloned login page, can require agents to run autonomously for long periods of time.